Every batch job at a genealogy site gets a "test-" or "prod-" prefix in the team's tracking spreadsheet, because experimental transcription runs and real ones are mixed together. The developer would like that separation to exist on the platform itself.

On Claude Models on Google Cloud (Anthropic managed), which is the Claude API reached through a Google Cloud project, workspaces do this. A workspace is a container for resources inside the Anthropic organization, and each one has its own workspace ID. The ID set for a request decides ownership: batches, files, skills, Claude Managed Agents sessions, and other workspace resources belong to that workspace. The developer creates a second workspace in the Claude Console under **Settings > Workspaces** and gives the experimental scripts its ID, which the beta SDK client reads from an environment variable:

```bash
export ANTHROPIC_GOOGLE_CLOUD_WORKSPACE_ID="wrkspc_01AbCdEf23GhIj"
```

The production scripts keep their own workspace's ID.